Clearing an override with Claude Platform's Rate Limits API means sending a limiter type with a `value` of `null` to the Set Workspace Rate Limits endpoint, after which the workspace inherits the organization's value again. Any settable limiter type can be cleared on any `model_group`, `web_search`, or `batch` group. Types that are readable but not settable behave differently: the list endpoints may return one such as `enqueued_batch_requests`, and sending it to the set endpoint produces a 400 error. Setting and clearing workspace limits isn't available on Claude Platform on AWS. In Python, `None` becomes `null`:

```python
limits=[{"type": "tokens_per_day", "value": None}]
```